Ticket triage is part of the `incident-investigate` skill in the claude-tag-oncall plugin for Claude Tag, and it runs in a team's Slack monitoring channel or wherever asked. When a person reports a customer problem, Claude finds the root cause from that customer's own failing case and explains it in plain language the reporter can pass on. It drafts the customer-facing reply and/or the fix for a person to review and send. Claude then follows the thread to closure, nudging it when it goes quiet and closing the loop with the reporter once the fix is verified.